Claude Opus 4.7 performs better on long-running tasks than prior models, Anthropic said in its April 16, 2026 article on using the model with Claude Code. Anthropic concluded that this makes it a good fit for tasks where supervision used to be the bottleneck. The examples it named were complex multi-file changes, ambiguous debugging, code review across a service and multi-step agentic work.